To hear the exact moment in a Bota recording that matched a question asked in Claude, the user presses Play. Another option is to open the complete transcript with its speakers and timestamps, where tapping a line starts playback there. Both controls belong to the interactive Bota card, which is how the Bota plugin displays its results in Claude.